**How to archive a Workspace on api.anthropic.com with curl**

These steps use the Archive Workspace endpoint of the Claude API, called directly at `api.anthropic.com`.

1. Put the ID of the Workspace in the shell variable `WORKSPACE_ID` and your API key in `ANTHROPIC_API_KEY`.
2. Send a POST with no body to `/v1/organizations/workspaces/{workspace_id}/archive`. The `Content-Length: 0` header marks the request as empty, and the key travels as a bearer token.

```bash
curl https://api.anthropic.com/v1/organizations/workspaces/$WORKSPACE_ID/archive \
    -X POST \
    -H 'Content-Length: 0' \
    -H 'anthropic-version: 2026-10-21' \
    -H "Authorization: Bearer $ANTHROPIC_API_KEY"
```

3. Check the status. HTTP 200 means success, and the body is a Workspace object whose `type` is `"workspace"`. In the example response, `archived_at` is filled with the timestamp `"2024-11-01T23:59:27.427722Z"`.
4. If the status is an error, look at `error.details.error_code` in the response body. The codes specific to Archive Workspace are reported in that field. One is `sandbox_egress_restricted`, which arrives with HTTP 403, and the other is `storage_attached_during_archive`, which arrives with HTTP 409.
5. Allow for other failures as well. Like any method of the Claude API, this one can return the general HTTP errors in addition to its own codes.